**First release of the email-agent demo: when, and what was it called?**

It was version 1.0.0, dated 2025-08-01 (August 1, 2025). That entry in the history of the email-agent demo, which lives in the anthropics/claude-agent-sdk-demos repository, marked the initial release of the Email IMAP Search Script. IMAP is a protocol for accessing email stored on a mail server, and the name described the job: the script supported searching email over IMAP with various criteria. If you come across the name "Email IMAP Search Script" while reading about the email-agent demo, it refers to what shipped in that first release, a TypeScript implementation with a class named `EmailSearcher`.